A sales director forwards a partner's confidentiality agreement to the in-house legal team and wants to know at a glance who is bound, for how long, and whether it can be signed. The triage-nda skill, invoked as `/triage-nda` in the Legal plugin of Anthropic's knowledge-work-plugins GitHub repository, answers this in Step 5 of its workflow. It tells Claude to output a structured "NDA Triage Report" that opens with this header:

```
## NDA Triage Report

**Classification**: [GREEN / YELLOW / RED]
**Parties**: [party names]
**Type**: [Mutual / Unilateral (disclosing) / Unilateral (receiving)]
**Term**: [duration]
**Governing Law**: [jurisdiction]
**Review Basis**: [Playbook / Default Standards]
```

GREEN means standard approval, YELLOW means counsel review, and RED means full legal review. The last line shows whether the organization's own playbook or the default standards were applied.